**A role in our Claude Enterprise organization seems to allow more than it did last month. How can I see what it grants today and how it changed?**

Those are two different lookups in the Compliance API. For the present state, call List Compliance Role Permissions, which returns the permissions granted to a role right now.

For the history, query the Activity Feed and filter on its RBAC (role-based access control) activity types. Two examples are `rbac_role_permission_added`, which is the one to look at for newly granted permissions, and `rbac_role_assigned`, which covers assignments of the role. The permissions endpoint describes current grants, so past assignments and permission changes come from the feed.